**UI Integration Guide for Zoom Video SDK Windows**

The UI Integration Guide for Zoom Video SDK Windows is a document in the video-sdk skill of the partner-built Zoom plugin for Claude, kept in the anthropics/knowledge-work-plugins GitHub repository. It covers three ways to put a user interface on the SDK. Win32 in native C++ uses the SDK directly, with no wrapper. WinForms in C# .NET requires a C++/CLI wrapper. WPF, also C# .NET, requires the same kind of C++/CLI wrapper and adds a BitmapSource conversion step.